To find out whether Claude actually follows the skills in a newly built plugin, give it the sort of work the plugin was made to handle and watch the result. A new chat serves for this, and in the Claude desktop app a Cowork task does too. Trying a real request in this way is how you test a plugin that came from **Create with Claude**, the option in claude.ai and the desktop app where Claude assembles the plugin from your description.